Would the company welcome a report from an outsider, or treat it as a nuisance? Henrik, a systems administrator who does no security research for a living, asks himself this after noticing what may be a weakness while browsing Anthropic's demos on GitHub.

The security policy of anthropics/claude-code-playground, kept in SECURITY.md, states Anthropic's position in two sentences. The first reads: "The security of our systems and user data is Anthropic's top priority." The second says: "We appreciate the work of security researchers acting in good faith in identifying and reporting potential vulnerabilities."

The appreciation is addressed to researchers who act in good faith, and it covers both finding and reporting potential vulnerabilities. Should Henrik validate what he noticed, the policy asks him to report it through Anthropic's HackerOne submission form rather than in a public issue.